**Replacing the environment key for Claude Managed Agents on Kubernetes**

Only the dispatcher reads the environment key in a Kubernetes install of Claude Managed Agents sandboxes, so swapping keys needs a restart of that one deployment. Get a new key from the Console, issued for the environment already in use, and write it as `ANTHROPIC_ENVIRONMENT_KEY` next to the environment ID and base URL in the Secret named `cma-environment`:

```sh
kubectl -n cma create secret generic cma-environment \
  --from-literal=ANTHROPIC_ENVIRONMENT_KEY="$NEW_KEY" \
  --from-literal=ANTHROPIC_ENVIRONMENT_ID="$ENV_ID" \
  --from-literal=ANTHROPIC_BASE_URL="$BASE_URL" \
  --dry-run=client -o yaml | kubectl apply -f -
kubectl -n cma rollout restart deployment/cma-dispatcher
```

The final command restarts `cma-dispatcher`. Hold off on revoking the previous key until its sessions are idle.